Timeliness, the last group in the earnings-analysis skill's quality checklist in anthropics/financial-services, has three items. The earnings update report is to be published within 24-48 hours of the company's earnings release. All data must come from the latest quarter. Consensus estimates, the Street figures against which a beat or miss is measured, must be the pre-earnings numbers rather than post-earnings ones.